Custom connectors in claude.ai point at an MCP tunnel's domain, and the tunnel that replaces a beta tunnel in Claude Enterprise has a new domain. Each connector therefore gets a new URL. An Owner adds every connector that wasn't added during setup, and members connect again. Once members have connected, an Owner opens **Organization settings > Connectors** and removes each custom connector that still points at the old domain.